On a small team shipping a Flutter app for remote music lessons, the server engineer and the mobile engineer disagree about who produces the credential that lets a user into a video call. The Flutter Video SDK "Session Join Pattern" in the Zoom plugin for Claude (repository `anthropics/knowledge-work-plugins`) assigns the job to the backend. The backend signs the Video SDK session token, which is a JWT. The app's part is to pass that token in the `token` field of `JoinSessionConfig`:

```dart
final joinConfig = JoinSessionConfig(
  sessionName: 'my-session',
  token: '<VIDEO_SDK_JWT>',
  userName: 'Mobile User',
  audioOptions: {'connect': true, 'mute': true},
  videoOptions: {'localVideoOn': true},
);
```

The string `'<VIDEO_SDK_JWT>'` is a placeholder for the backend-signed token. Signing is the first step of the pattern and comes before the config is created, so the server engineer owns signing and the mobile engineer fills in `token`.